To save time, a developer at an insurance claims software company plans to declare that the existing Claude organization contains no health data, then turn on extra safeguards right there. The company has two arrangements with Anthropic: a Business Associate Agreement (BAA) and Legacy Zero Data Retention (ZDR).

That combination changes the route to Enterprise Frontier Safeguards (EFS), the beta program on Claude Platform that the developer wants. When a company has both a BAA and Legacy ZDR, it should use EFS in a new organization.

The declaration itself is the step to skip. The company should not confirm that its current organization is free of protected health information (PHI). This applies to both channels: the Verification Portal (https://portal.anthropic.com) and the Anthropic account team. The developer leaves the current organization unconfirmed and takes EFS to a new one.